To reproduce a bug, Beatriz copies a token from one of the VMs that run her team's Claude Code work and plans to call the Anthropic API with it directly from her laptop. A colleague tells her that it probably won't work that way.

The colleague is describing the default in a self-hosted Agent Proxy setup. The VM is a runner, which registers with Anthropic and takes sessions, the Claude Code processes that do the work. By default, a runner and its sessions hold tokens that work only through an Agent Proxy for their environment. The tokens that the Anthropic API accepts directly are kept by the proxy, in memory.

The default isn't universal: some tokens also work without the proxy, such as those of a session on a runner that registers directly. Beatriz first checks which kind her VM holds.